Some teams want one group of Claude Code users to try plugin changes early while everyone else stays on a stable version. The way to do it is to host the same plugins in two marketplaces, each pointing at a different ref, and to register one marketplace per group. With marketplaces named `stable-tools` and `latest-tools`, the stable group's settings contain:

```json
{
  "extraKnownMarketplaces": {
    "stable-tools": {
      "source": { "source": "github", "repo": "your-org/stable-tools" },
      "autoUpdate": true
    }
  }
}
```

An equivalent entry for `latest-tools` goes to the early adopters. The two marketplaces then act as release channels.